**Worked example: rolling out Claude memory after an upgrade to Enterprise**

A design firm's Claude organization was created in 2025 and upgraded to the Enterprise plan in December 2026. Its owner, Priya, expects memory, the feature that carries context from chats into new conversations, to be on for everyone.

*Step 1: find the date that counts.* Memory starts on for members of Team and Enterprise organizations created on or after October 31, 2026 (Pacific Time), unless a member previously turned it off with the same account, and members may turn it off whenever they like. For upgraded organizations, the first creation date applies. The firm dates from 2025, so memory is off until each member turns it on. HIPAA-enabled organizations, those on Claude's government platforms and Claude for Teachers organizations don't start with it on either.

*Step 2: treat sensitive topics separately.* A colleague, Tomas, turns memory on. That doesn't enable sensitive topics such as health or politics, which are a second organization control. Even after Priya allows them, nothing in those categories is saved for Tomas until he opts in himself.

*Step 3: see who manages the entries.* Tomas opts in. He can now view and delete individual sensitive entries, or turn sensitive topics off so that no new ones are saved. Priya can't view or edit his individual memories.

*Step 4: read the audit log.* Audit logging is available on Enterprise plans only. It records owners turning org-level memory controls on or off, and standard conversation access logging applies to memory entries. When Tomas edits a memory, that edit isn't logged. Memory entries are included in standard conversation history exports.